**I changed one word near the top of my long system prompt. The rest is identical, so Claude's prompt cache should still cover those later paragraphs, right?**

It won't. Prompt caching in the Claude API is a prefix match: a request is compared with cached content from the beginning onward. Any byte that changes anywhere in that prefix invalidates everything cached after that point, even when the later text is the same as before.

The size of the edit doesn't matter, since the comparison is at the byte level. Its position does matter. A one-word edit near the top throws away the cached content that follows it, which in your case is nearly the whole prompt.